**Username/password credential in Claude Tag: size limits? Can the username be empty?**

An empty username isn't accepted. For a `basic` credential in a Claude Tag Bundle, `username` has to be between 1 and 512 bytes, so it needs at least one byte. The `password` can be up to 8,192 bytes. These limits belong to the Claude Tag API, which is in beta and open to Claude Enterprise organizations only.

A request that breaks either limit returns `400` without an error code, so check both byte lengths if you see that response. When you're adding a credential and the API refuses any field, it stores nothing, and you resend the whole corrected request.